**Code review: adding code execution to a Python reporting service**

The pull request adds code execution, the Messages API tool that lets Claude run its own Python in a container on Anthropic's side. The new declaration is this line, and the request passes it as `tools=TOOLS`:

```python
TOOLS = [{"type": "code_execution_20260120", "name": "code_execution"}]
```

**Comment 1, tool declaration: approved.** A single entry in the list is all that enabling code execution requires. The entry has its `type` and its `name`, and the request passes the list correctly.

**Comment 2, version: please verify.** In `code_execution_20260120`, the trailing date is the tool's version. Where did this value come from? Current versions appear in the Tool reference, and the `type` string should be copied from that list.

**Comment 3, paused turns: change requested.** The service never inspects `stop_reason`. When that field is `pause_turn`, the API has paused a long-running turn. Add a branch that returns the response's content to the API as an assistant message, so that Claude carries on. The follow-up request has to use the same tools, so pass `tools=TOOLS` there as well.

**Comment 4, deployment target: question.** The description does not say where the service will call Claude. As of October 2026, the tool runs on the Claude API, on Claude Platform on AWS, on the Anthropic-managed Claude models on Google Cloud, and on Microsoft Foundry deployments that are hosted on Anthropic. Please state which of these the service uses before merging.